Getting Pydantic AI code right from the beginning is the stated aim of one plugin in the Claude marketplace on claude.com. The marketplace entry describes its purpose in these words: "Write accurate Pydantic AI code from the start." The plugin behind that entry is called Pydantic AI, the same name as the subject of the code it is meant to help with.